**What do I need before Claude can work across my Office apps?**

Cross-app mode, which lets Claude read from one Microsoft 365 app and change another, has these prerequisites:

- A paid Claude plan: Pro, Max, Team, or Enterprise.
- Four add-ins installed from Microsoft AppSource: Claude for Excel, Claude for PowerPoint, Claude for Word, and Claude for Outlook.
- One activation per app: open each app and activate its add-in at least once before you try cross-app features.

You also have to sign in with your Claude account directly, because connections through Amazon Bedrock, Google Cloud Vertex AI, Microsoft Foundry, or an LLM gateway don't support working across apps. After that, check that "Let Claude work across files" is on in each add-in's Settings.